**What does "external use" mean in the Claude Cyber Verification Program?**

External use is security work you do for your customers, or a product your customers use. A service in which your staff use Claude to do security work for a customer falls under it, and so does a security product you built that customers work with.

Being approved for a Cyber Verification Program (CVP) tier doesn't include it. Tier approval covers internal use, meaning work on your own organization's code, products, and infrastructure, plus independent bug bounty research and coordinated disclosure within the program's rules. External use requires a second, separate approval, which comes after you have joined CVP and been approved for internal use.